How an image gets in front of Claude depends on where the person is working. In a chat at https://claude.ai/, the file can be dropped straight onto the chat window or uploaded the way other files are. At https://platform.claude.com/playground, the Claude Console's Playground, it is attached to a **User** message block, and any such block will do. From program code, it goes into an API request. All three routes lead to the same capability, called vision.